When a deal closes, Andre's sales team renames its Slack channel from `deal-acme` to `account-acme`. After one such rename, a rep starts a new thread and finds that Claude no longer has the access it had the week before, though it is the same channel.

The team's access came from a Claude Tag channel rule for `deal-*`, which attaches a bundle of access to channels by pattern. A rule matches a channel by its name, not its channel ID. After a rename, the channel gets the bundles of rules that match the new name and loses whatever rules matching only the old name gave it. As with other access changes, this takes full effect in new threads.

To keep the access, an Owner can add a rule for `account-*` with the same bundle, or an admin can attach the bundle directly on the channel's page with **Add > Bundle**.